**No settings panel for workflow limits**

A chess-coaching platform has its agent annotate thousands of tournament games. The product manager requests an admin screen with sliders for parallel workers, job duration and title length, since long tournament names keep getting clipped.

Such sliders would have nothing to control. The jobs are dynamic workflow runs in Claude Managed Agents (beta), which the agent starts for work with many pieces, and their limits are server-set and not configurable. That includes the clipping: run and phase names are cut to 64 characters and descriptions to 256.

It covers the rest too: 64 threads working at once today (not promised by the API), 1,000 over a run's life (not a hard ceiling), a default 24-hour lifetime that only the agent can shorten, and 10 open runs per session by default. The server also limits workflows in other ways, so staying under these numbers doesn't rule out hitting a limit.